The platform team at a furniture retailer has budgeted a sprint to run an assembly-instructions agent on its own machines. One engineer spent an hour hunting for something to install and found nothing he could download.

Self-hosted Claude Managed Agents arrives as a release archive, a `.tar.gz` file, and the download is gated. An organization without access asks its Anthropic account team for it.

The engineer should first find out whether the retailer already has access. If he belongs to a Claude Console organization that does, he signs in to the Claude Console at https://platform.claude.com and switches to that organization. With the archive in hand, he extracts it and moves into its `compose` directory, replacing `<archive>` with the file's name minus `.tar.gz`:

```bash
tar -xzf <archive>.tar.gz && cd <archive>/compose
```

A coding agent that helps with setup can't fetch the archive for him, because only the person can download it.